A sports-statistics app runs many tool lookups for each fan question. The developer is considering letting Claude drive those lookups from code, and he assumes nothing lingers at Anthropic because the request still goes to the ordinary messages endpoint.

The feature is programmatic tool calling, used through the Claude Messages API at `/v1/messages` with the `code_execution` tool. It is built on code execution containers, and data is retained for up to 30 days. It is eligible for neither zero data retention (ZDR, whether Legacy ZDR or Enterprise Frontier Safeguards ZDR) nor HIPAA readiness.

So his assumption is wrong: standard Messages API calls are eligible for both arrangements, but programmatic tool calling has its own rating. An organization with ZDR should not expect the API to block it, and the data it handles sits outside the arrangement under the 30-day limit.